Two actions can follow a platform's status check on an Enterprise Frontier Safeguards (EFS) customer: moving the customer's traffic off EFS, or asking the Anthropic account team. Asking the account team fits the case where a feature the platform depends on reads `inactive` although the platform left the eligibility mark in place. Customers served with zero data retention (ZDR) instead of EFS are the exception to both actions and fall under the rules for stopping ZDR. Moving traffic is triggered by the value `rejected` in the user profile's `programs.efs.status`, which C# and Go name `Programs.Efs.Status`.